An order schema might place an address inside a customer inside an account, with optional fields at every level. Each such layer adds to what the Claude API has to compile for structured outputs, and flattening the layers where you can helps with `Schema is too complex for compilation.` A valid schema that keeps giving trouble should go, with its definition attached, to Claude support at support.claude.com.